**How the results for an incident ID query improved**

Asked "what happened with INC-2023-Q4-011?", an embeddings-only search put Section 3: Financial Analysis directly behind Section 10: Cybersecurity Analysis. A second approach produced a much better list: the incident report itself in Section 10 (score about 0.0325), relevant context in Section 2: Software Engineering (about 0.0320), and Section 5: Legal Developments (about 0.0308). That second approach combined vector search with BM25 keyword matching. It is the hybrid, multi-index retrieval-augmented generation (RAG) pipeline built in Claude Academy's course on Claude with Google Cloud's Vertex AI.